**Annotated instruction: three sentences for Claude Opus 5 with thinking disabled**

Some integrations must run Claude Opus 5 without thinking, the reasoning that the model does before replying. In that mode two artifacts occasionally reach the visible output: tool calls written as plain text, which never run, and internal XML tags such as `<thinking>`. One combined instruction mitigates both.

```text
When you use a tool, you may say a brief sentence first. If no tool can express what the user asked for, say so instead of guessing. Do not include internal or system XML tags in your response.
```

**Sentence one** grants explicit permission to speak before a tool call.

**Sentence two** offers a way out when no tool fits. Claude Opus 5 can tell the user so, which gives it an alternative to forcing a call.

**Sentence three** bans internal tags in general terms. The generality is deliberate: instructions that call out thinking tags by name are less effective, so the wording should not be "improved" by naming them.

**What to delete alongside it.** If the system prompt has a rule instructing the model not to think or not to reason, remove that rule. On Claude Opus 5 with thinking disabled, such an instruction increases tag leakage.

**When the instruction is the wrong tool.** These sentences are a fallback for integrations that have to keep thinking off. If the only motive for disabling thinking was token cost, the better move is to keep it enabled and lower the effort level, the setting that controls how much the model thinks. That is the primary mitigation for both artifacts, and for most tasks Claude Opus 5 performs better with thinking enabled at `low` effort than with thinking disabled at similar cost.